**Do I have to list every engineering group one by one?**

*We have dozens of groups starting with `eng-`, and I'm mapping them to roles on a self-hosted Claude Managed Agents server.*

A pattern covers them. Each item under `roles` in the issuer entry pairs one `group` with one `role`:

```yaml
roles:
  - group: cma-admins
    role: admin
  - group: "eng-*"
    role: developer
```

Two limits apply. Keep patterns away from `admin`, which should map to exact group names, as `cma-admins` does here.

These entries are also unsafe when the identity provider signs tokens for all its customers under one issuer URL, as Google and GitHub Actions do. Outsiders can obtain a token for your audience there, so list only quoted values that your own callers hold, with no `*` or `?`.